A newly hired engineer at a warehouse-robotics vendor is told to prototype a maintenance agent that runs on the company's own server. She looks for a way to get started and isn't sure whether the company needs to ask for anything.

Self-hosted Claude Managed Agents is available on request, and there are two cases. If her company doesn't have access yet, someone contacts the company's Anthropic account team to request it. If she belongs to a Claude Console organization that already has access, she signs in to the Claude Console at https://platform.claude.com and switches to that organization.

Because access is tied to the organization, a person who belongs to several should select the one that was granted access. Her first move is to ask colleagues whether such an organization exists, and to go to the account team if none does.